**The Excel demo agent and its xlsx skill**

The anthropics/claude-agent-sdk-demos repository includes an agent that is specialized for Excel. It lives in the `excel-demo/agent` folder, and it works with spreadsheets through a skill named xlsx. The skill is a set of files that the agent has access to, and those files are kept inside the agent folder at `.claude/skills/xlsx/`.

The xlsx skill gives the agent five capabilities. It can create new spreadsheets that contain formulas and formatting. It can read spreadsheet data and analyze it. When a spreadsheet already exists, the skill can modify it while preserving the formulas in it. The skill also covers data analysis and visualization. Its fifth capability is formula recalculation, which means computing the values of a spreadsheet's formulas again, and for this the skill uses LibreOffice.

That last capability explains one of the three parts of the agent's setup:

- Python 3.13.5
- LibreOffice, which is there for formula recalculation
- A Python virtual environment that holds the required packages

Suppose that a person has an expense workbook whose totals are formulas, and wants a new category added. The task draws on several capabilities of the xlsx skill at once. Reading the data shows what is already in the workbook, modifying it adds the category while the existing formulas are preserved, and recalculation through LibreOffice computes the totals again after the edit.